**Q: `test-generator` agent in the `code-quality` sample: what's its process?**

It has five steps, set out in `agents/test-generator.md` of the sample Claude Code plugin from the `plugin-structure` skill (`plugin-dev` plugin, repository `anthropics/claude-plugins-official`):

1. Code analysis, to understand function purpose and logic.
2. Path identification, mapping all execution paths.
3. Input design, creating test inputs that cover all paths.
4. Assertion design, defining expected outputs.
5. Test generation, writing tests in the project's framework.

According to the agent file, the generated tests include happy path scenarios, edge cases and boundary conditions, error handling verification, mock data for external dependencies and clear test descriptions.